The `scripts/` directory of the clinical-trial-protocol-skill, a skill in Anthropic's life-sciences repository that generates protocols for medical devices or drugs, contains two utility scripts written in Python:

```
scripts/
├── sample_size_calculator.py        # Statistical power analysis
└── test_sample_size_calculator.py   # Unit tests for the calculator
```

The first file, `sample_size_calculator.py`, performs statistical power analysis. The second, `test_sample_size_calculator.py`, holds the unit tests that check the calculator.